# The three text editor tool versions in the Claude Messages API

A request to the Claude Messages API (`POST /v1/messages`) declares a text editor tool by adding an object to its `tools` array. Two fields identify the entry. The `type` is a dated version string, and the `name` is the word by which the model calls the tool and by which it appears in `tool_use` blocks. Each `type` is paired with one fixed `name`:

| `type` | `name` |
|---|---|
| `text_editor_20250124` | `str_replace_editor` |
| `text_editor_20250429` | `str_replace_based_edit_tool` |
| `text_editor_20250728` | `str_replace_based_edit_tool` |

The two later versions therefore share a name, and only `text_editor_20250124` goes by `str_replace_editor`.

All three versions accept the same five optional fields: `allowed_callers`, `cache_control`, `defer_loading` (a boolean), `input_examples` (an array of maps) and `strict` (a boolean). The `allowed_callers` array draws its entries from four values, which are `"direct"`, `"code_execution_20250825"`, `"code_execution_20260120"` and `"code_execution_20260521"`.

One further field belongs to `text_editor_20250728` alone. Its optional `max_characters`, a number of at least 1 or null, caps how many characters are displayed when a file is viewed. When the field is not specified, the whole file is displayed. Neither `text_editor_20250124` nor `text_editor_20250429` lists `max_characters`, so an application that wants shortened file views should declare the `20250728` version:

```json
{
  "type": "text_editor_20250728",
  "name": "str_replace_based_edit_tool",
  "max_characters": 10000,
  "allowed_callers": ["direct"],
  "strict": true
}
```

With this entry, a file view shows at most 10,000 characters.